**One class for Zoom command channel tasks**

Sending (`SendToAll`, `SendToUser`), reporting connection status (`IsConnected`), taking callbacks from the delegate (`OnCommandReceived`, `OnConnectResult`) and registering a message callback (`SetMessageHandler`) are gathered into one class in the Zoom plugin's Windows Video SDK example, in Anthropic's knowledge-work-plugins repository. The registered callback receives an `IZoomVideoSDKUser*` and a `const std::wstring&` and returns void. The class is `CommandHandler`, declared after the `zoom_video_sdk_interface.h` include and the `USING_ZOOM_VIDEO_SDK_NAMESPACE` line.

```cpp
#include "zoom_video_sdk_interface.h"

USING_ZOOM_VIDEO_SDK_NAMESPACE
```

```cpp
using MessageCallback = std::function<void(IZoomVideoSDKUser*, const std::wstring&)>;
```